**Q: Tab toggles thinking in Claude Code, right? I keep pressing it and thinking doesn't switch.**

Tab was the old key. Claude Code 2.0.72 (December 17, 2025) changed the thinking toggle from Tab to Alt+T, and the stated reason was to avoid accidental triggers. Press Alt+T to turn thinking on or off.

While you are updating your habits from that release, note that 2.0.72 also sped up @ mention file suggestions, the file names offered when you type `@` in a prompt. They became about 3× faster, and that figure was reported for git repositories specifically.